**I remember the savings figures Anthropic published a while back. Can I reuse those to size cost levers for our Claude API workload?**

Use a current copy of Anthropic's Cost Optimization page instead, since per-model figures change with each model release. Sizing a lever combines two inputs: your workload's spend components, measured or estimated, and the measured expectations published on that page. Prices need the same care. The cache-read rate is a fraction of base input that differs by model, so take it from the Pricing page for the model you run. If you cannot get the Cost Optimization page, don't fill the gap from memory; carry that lever's savings ceiling as a relative bucket such as largest, medium or small. Published expectations are directional, not guarantees.